Sofia wrote a script that condenses thousand-line test logs into one summary sentence for Claude Code. It returns that sentence as plain text, yet Claude keeps quoting lines from the full log.

The trouble is the shape of the value. In a `PostToolUse` hook, which runs after a tool completes, `updatedToolOutput` must match the tool's output shape. When it doesn't match for a built-in tool, Claude can get what the tool returned instead of the replacement. Built-in tools return structured objects rather than plain strings: `Bash` returns `stdout`, `stderr`, `interrupted` and `isImage`. Sofia's summary belongs in `stdout`, inside an object with those fields.

MCP tools differ. For them, the hook returns either a string or an array of content blocks:

```json
[{"type": "text", "text": "[redacted]"}]
```